**Q: Our close commentary often just says "timing" or "various small items." I assume that's acceptable shorthand under the finance plugin's variance-analysis skill?**

No, Anthropic's variance-analysis skill lists both among the anti-patterns to avoid. "Timing" fails when it doesn't specify what was early or late and when it will normalize. "Various small items" is not enough for a material variance, which must be decomposed further.

Four other patterns are on the list. One is the circular explanation, such as "Revenue was higher than budget due to higher revenue." Another is the vague one, such as "Expenses were elevated this period," which says neither which expenses nor why. The skill also warns against writing "one-time" without explaining what the item was, and against focusing only on the largest driver while ignoring offsetting items.